**`search_tools(query, top_k)`**

`search_tools` is the Python function that searches for tools by semantic similarity in the Claude Cookbook recipe "Tool search with embeddings". Its signature is:

```python
def search_tools(query: str, top_k: int = 5) -> list[dict[str, Any]]:
```

The `query` argument is a natural-language description of the tool that is needed. The `top_k` argument sets how many top tools come back and defaults to 5. The returned list contains the tool definitions most relevant to the query.